Each message to a solar installer's field assistant carries the same lengthy equipment guide to the Claude API. The developer wants faster replies and is about to start comparing models.

In a measured latency search, caching is settled before that comparison. The developer takes one representative request shape and times it cold against cached, repeating the timing. If caching is kept, it joins the baseline, the current setup that every candidate is compared with.

The timing doesn't excuse caching from the eval, the scored set of test tasks. Where the search itself turned caching on, as it would for this assistant, the first pass carries one baseline without it. Only after caching is settled does the sweep over model, effort and thinking begin.